About every 10 seconds is the polling interval for a newly triggered cost basis calculation in TRES Finance. Claude keeps fetching the status from the `costBasisGetStatus` query until the value is `DONE`, then presents per-asset results and financial issues automatically. The interval and the follow-up are instructions in tres-cost-basis, the cost basis skill in the TRES Finance plugin for Claude Code.